The mcp-builder skill, Anthropic's guide to creating MCP (Model Context Protocol) servers, warns against mixing the two major versions of the MCP TypeScript SDK in one project. Its reason is that v1 code samples don't apply to v2. Those samples can be recognized by their imports, which come from paths of this form:

```
@modelcontextprotocol/sdk/...
```

The v2 SDK is a different package, `@modelcontextprotocol/server`.